**I know the hosted Managed Agents service well: Claude API key, make requests, done. What fills that slot when the service runs on our infrastructure?**

The server API key does. With self-hosted Claude Managed Agents, you run the service as your own server with its own database, and the server API key plays the part that a Claude API key plays with the hosted service that Anthropic runs. It authenticates requests to your server, and it is generated during setup. Your applications, the `ant` CLI and the admin CLI (`cma-server-admin`) hold it. Your server has the same API as the hosted service, so the SDK and the `ant` CLI work with it, though some features exist only on the hosted service.